# Troubleshooting: two pairs of Claude Code features that get confused

**Symptom: you want Claude to fill in a form on a site where you are signed in, and you reached for computer use.**
The Chrome integration is built for this job. It controls your browser and automates tasks with the sessions you are already logged in to, which suits form filling, web app testing and sites that have no API.

**Symptom: the task involves an application outside the browser, and you set up the Chrome integration.**
Chrome covers browser tasks. Opening apps and controlling the screen on macOS is the job of computer use. Check your plan as well, because the CLI provides computer use on macOS with a supported plan, and Desktop also requires a supported plan.

**Symptom: you want a CI failure or a Telegram message to reach a session, and you enabled Remote Control.**
Look at Channels instead. A channel pushes events into a session from a chat app such as Telegram or Discord, or from a server of your own. Claude runs on your machine in the CLI, and you either install a channel plugin or build one.

**Symptom: you want to steer a running session yourself from your phone, and you started installing a channel plugin.**
Remote Control is the feature for driving a live session from a phone or browser. Run `claude remote-control` or `/remote-control`, then connect from the Claude mobile app or claude.ai/code. Claude continues to run on your own machine, in the CLI, Desktop or VS Code.